**Comparison: How multi-agent-swarm and ralph-loop Guard and Update Their State Files**

Two Claude Code plugins, multi-agent-swarm and ralph-loop, each keep state in a markdown file with YAML frontmatter (configuration lines between `---` markers). They treat a missing file alike, and they edit single fields in nearly the same way.

| Aspect | multi-agent-swarm | ralph-loop |
|---|---|---|
| State file | `.claude/multi-agent-swarm.local.md` | `.claude/ralph-loop.local.md` |
| Hook script | `hooks/agent-stop-notification.sh` | `hooks/stop-hook.sh` |
| Field edited | `pr_number` | `iteration` |
| Temp file | `temp.md` | `${RALPH_STATE_FILE}.tmp.$$` |

**Purpose and early exits.** The multi-agent-swarm hook notifies the coordinator when an agent goes idle. The ralph-loop hook prevents the session from exiting so that the loop continues. Each script begins by testing for its state file and exits 0 immediately when the file is absent. For ralph-loop, an absent file means that no loop is active, so the session is allowed to stop. The multi-agent-swarm hook has a second gate: any `enabled` value other than `true` makes it exit 0 with no notification.

**Updates.** In multi-agent-swarm, `commands/launch-swarm.md` writes the file at swarm launch with a heredoc to `$WORKTREE_PATH/.claude/multi-agent-swarm.local.md`, starting from `pr_number: TBD` and `enabled: true`. Once the pull request exists, the number is filled in:

```bash
sed "s/^pr_number: .*/pr_number: $PR_NUM/" \
  ".claude/multi-agent-swarm.local.md" > temp.md
mv temp.md ".claude/multi-agent-swarm.local.md"
```

The ralph-loop hook raises its counter atomically whenever the loop continues:

```bash
TEMP_FILE="${RALPH_STATE_FILE}.tmp.$$"
sed "s/^iteration: .*/iteration: $NEXT_ITERATION/" "$RALPH_STATE_FILE" > "$TEMP_FILE"
mv "$TEMP_FILE" "$RALPH_STATE_FILE"
```

In both updates, `sed` writes to a separate file and `mv` puts it in place of the original.